**Default cloud LLM at Cox Communications?**

Anthropic, accessed through Amazon Bedrock. Eric Pace, Head of AI at Cox Communications, stated the rule in Anthropic's Q&A dated June 25, 2026: "Our default guidance to teams is: if you're going to use an LLM in the cloud, use Anthropic through Amazon Bedrock unless there's a specific reason to deviate." LLM stands for large language model. The guidance is a default with an exception, so a Cox team that has a specific reason can choose something else. Pace said the alignment between the two companies' values made the choice easy.